Moving an eligible customer's Claude traffic into your zero data retention (ZDR) AWS account on Amazon Bedrock involves more than changing the destination. ZDR there applies to the account as a whole, and each request made on a customer's behalf still needs to show which customer it's for. After your Anthropic account team has confirmed ZDR, send the traffic with that identifier placed in the body of the request. The identifier is the end customer's user profile ID.